`model_binding_mismatch` is the `reason` that `input_transformations` gives for each thinking block dropped because the receiving model can't read it. The listing appears when the request sends the `thinking-binding-controls-2026-08-01` beta header. Such drops occur when a router switch, a client-side retry, or a classifier refusal fallback moves a conversation from Claude Fable 5.2 to another model, Claude Fable 5 included. The request succeeds, and the dropped input tokens aren't billed.